An airline's operations team runs one Claude Enterprise MCP tunnel from two Kubernetes clusters to serve a crew-scheduling tool. A test call from claude.ai succeeded, yet the engineer can't say whether the newly added cluster handled anything.

With several clusters or hosts, she reads the log of `mcp-proxy`, the tunnel stack's proxy, on each. She has the member repeat the tool call until every one shows a new line. The exception is a procedure that names the install to test. On each cluster she runs this within 2 minutes of a call:

```bash
kubectl -n mcp-tunnel logs -l app.kubernetes.io/component=gateway \
  -c mcp-proxy --prefix --tail=-1 --since=2m | grep "request completed"
```

Because the new cluster is another install of an existing tunnel, she keeps testing until its own log shows `request completed` with status `200` or `202`.